An app that manages emergency addresses in Zoom Phone needs a different granular OAuth scope for each operation. Reading is split in two: the plural `list_emergency_addresses` resource covers the list, while the singular `emergency_address` covers details, adding, updating and deleting. The `:admin` names appear below, and each also exists with `:master` in place of `:admin`. They belong to the Emergency Addresses table in the `oauth` skill of the Zoom plugin for Claude (anthropics/knowledge-work-plugins).

```
phone:read:list_emergency_addresses:admin
phone:read:emergency_address:admin
phone:write:emergency_address:admin
phone:update:emergency_address:admin
phone:delete:emergency_address:admin
```